It is midnight, and a student has read a Property opinion several times. She understands the outcome but cannot get the holding into a sentence. Her roommate, who has not read it at all, just wants a summary.

The case-brief skill in Anthropic's claude-for-legal law-student plugin treats them differently. Even if asked, it will not write a full brief from a case name alone, and "Summarize this case for me" is refused, because a brief is for remembering and remembering requires writing. The only exception is an explicit override like this one: "I've read it three times, I'm stuck on phrasing the holding, just give me a starter sentence so I can rewrite it." The skill then has Claude write a minimal starter with `[VERIFY]` flags and prompt her to rewrite it in her own words before it goes into an outline.